# Design note: one managed settings file that adds a server and rejects another in Claude Code

**Goal.** A platform team wants all developers to have a search server over MCP (Model Context Protocol). It also wants sessions to skip a server named `filesystem` that several repositories define in their project `.mcp.json` files.

**Proposed `managed-settings.json`:**

```json
{
  "managedMcpServers": {
    "search": {
      "type": "http",
      "url": "https://search.example.com/mcp"
    }
  },
  "disabledMcpjsonServers": ["filesystem"]
}
```

**Why the first key is an object.** `managedMcpServers` defines servers, so it maps each server name to a configuration in the `.mcp.json` shape for an `http` or `sse` server. The `url` is mandatory and must use `https://`, while `headers`, `oauth` and the remaining HTTP and SSE options are optional. An entry that fails validation is dropped. Without the key, managed settings contribute no servers. It needs Claude Code v2.1.259 or later and must live in managed settings.

**Why the second key is an array.** `disabledMcpjsonServers` only refers to servers that a project already defines, so it lists their names exactly as `.mcp.json` spells them. It could go in any settings file, and a session that loads a file listing the name skips that server with no question asked.

**What developers can still do.** They keep the servers that they add and can turn `search` off, though not edit or remove it. Approving `filesystem` through `enabledMcpjsonServers` or `enableAllProjectMcpServers` won't connect it, because rejection takes precedence over both.

**Known gap.** `search` won't be provided this way in the Claude Desktop app's Cowork sessions, or in its Code tab on a third-party deployment.